**A Claude Code hook script won't start, or can't parse its JSON**

If a Claude Code hook script isn't running at all, give the file permission to execute with `chmod +x ./my-hook.sh`, substituting your own script's name. A different failure occurs when the script calls a JSON parser that can't be found. You can rewrite the parsing with Python or Node.js, or install the missing tool. In the hook's error output, this second case shows up as "jq: command not found", and the tool to install is `jq`.